**Comparing the Two URL Routing Paths in the Zoom Virtual Agent iOS Samples**

URL routing policy means the rules an app applies when deciding what to do with a link. The iOS reference map in the Virtual Agent skill of the partner-built Zoom plugin, part of Anthropic's knowledge-work-plugins GitHub repository, observes that the Zoom Virtual Agent iOS samples do not keep this policy in one place. It is split between two mechanisms.

| Mechanism, as the map names it | Part of the code involved | Further note from the map |
|---|---|---|
| Delegate interception | A delegate | Holds one share of the URL routing policy |
| Message-handler command processing | A message handler | Holds the other share; the message handler constants in the sample code still use legacy naming |

The practical consequence is that reading only one mechanism gives an incomplete picture. A developer who studies the delegate alone misses whatever routing the message handler performs when it processes commands, and the reverse is equally true.

The message handler side carries an extra caution. Because the map reports that the constants for message handlers retain legacy naming in the sample code, the names found there should be read as older ones.

A second comparison, between languages, turns up no behavioral split. The map states that the Objective-C and Swift variants of the samples expose equivalent bridge behavior. For the bridge, then, the map records no difference between the two languages, while for URL routing it records a division between delegate interception and message-handler command processing. These are all patterns that the plugin observed in the samples.